**Creating and maintaining Claude Tag bundles in TypeScript**

A new Claude Tag bundle comes from a POST to /v1/organizations/claude_tag/bundles, and a GET on that path lists existing bundles. Once a bundle's ID is known, GET and POST on /v1/organizations/claude_tag/bundles/{bundle_id} read it and change it. Deleting a bundle is the missing operation, since the Anthropic TypeScript SDK defines only `create`, `retrieve`, `update` and `list` on the beta resource `client.beta.organization.claudeTag.bundles`.

```typescript
const { bundles } = client.beta.organization.claudeTag;

await bundles.create({ ...params });             // BetaClaudeTagBundle
await bundles.retrieve(bundleID, { ...params }); // BetaClaudeTagBundle
await bundles.update(bundleID, { ...params });   // BetaClaudeTagBundle
await bundles.list({ ...params });               // BetaClaudeTagBundlesPageCursor
```